**Served version versus installation setting**

The served version and the installation setting are two separate controls in the Plugins API (Claude Enterprise only). The served version determines which build of a plugin members get, and the installation setting determines who can use the plugin. Changing the first does nothing to the second. A plugin created with `POST /v1/organizations/plugins` takes its installation setting from its marketplace's default, and that default is `not_available` unless someone has set one.